**Q: Paging through beta files in PHP: my loop reads `hasMore` and passes `lastID` as `afterID`. It stopped working. Fix?**

The pagination style changed in version 0.45.0 of the Anthropic PHP SDK (2026-08-31). This call now returns an `Anthropic\PageCursor`:

```php
$page = $client->beta->files->list();
```

The cursor has `data` and `nextPage`, and the method paginates with `page` / `ids`. It replaced an `Anthropic\Page` that had `data`, `hasMore`, `firstID` and `lastID` and paginated with `beforeID` / `afterID`. Rewrite a manual loop around `nextPage` and `page`.

`pagingEachItem()` was left unchanged by the release, so code that iterates over files with it needs no pagination edits.